A solo administrator at a small studio has never configured a network gateway for Claude Code runners and would like an assistant to walk him through it. He wonders whether to paste the key into the chat and let it finish the job.

The Claude Code CLI can read the setup pages for the self-hosted Agent Proxy, which is in public beta, and help him through the steps. The secrets stay with him, though. He should type the Agent Proxy key and any passwords himself, in his own terminal, outside any Claude Code session. He should also review each change before it runs. His permission mode in Claude Code decides which commands run without asking, so it determines when he is prompted during the setup.